**Decision Guide: Which Financial Analysis Workflow to Run in Claude**

Three financial workflows in Claude share one sequence: Retrieve data from integrated sources, Analyze it to generate insights, and Create a professional deliverable for decision-making. All three assume that the needed data integrations are enabled, and a provider may require its own subscription or API key. The choice among them depends on the question being asked.

**Is one company worth investing in?** Run the single-company investment memo workflow. It draws on publicly available data through Claude's integrations and works for any public company with sufficient data coverage. The result is a concise memo for initial screening or investment committee review.

**Which company in a sector is most attractive?** Run the competitive analysis presentation workflow, which applies to any sector where comparable metrics exist. It begins with S&P Global data for a peer group, such as the SaaS companies with tickers CRM, NOW and DOCU: market cap, P/E ratios, revenue growth and EBITDA margins. A second request pulls 8 quarters of revenue, which helps separate sustainable growth from temporary momentum.

**How have existing holdings performed?** Run the portfolio performance review workflow. It analyzes a portfolio for quarterly performance reporting and ends in an interactive dashboard for internal review or client reporting. It scales to any holdings where data is available.

| Subject | Condition | Output |
|---|---|---|
| One public company | Sufficient data coverage | Investment memo |
| Peers in a sector | Comparable metrics exist | Presentation |
| Existing portfolio | Data available for holdings | Interactive dashboard |